**When Claude gets a file path and not the file: the Inference hooks view**

Sometimes Claude receives only the path to an attached file. The transcript posted to a Claude Enterprise Inference hooks server then shows only whatever text tools return from that file. More generally, the wording of a document has no single location in the request, so a verdict that depends on it requires looking in three places: the `text` field of `attachment` blocks, the `text` field of `text` blocks, and the `content` field of `tool_result` blocks.